To receive a Claude Messages API response piece by piece and still end up with the assembled final message, code written with the Python, TypeScript or Ruby SDK should call `messages.stream()`, the recommended streaming method in those three SDKs. It gathers the server-sent events into the finished message and turns streaming on by itself. The underlying request field is `stream`; passing `true` there yourself gives a raw event stream from the SDK.